**Q: I edited hooks and `.mcp.json` on the branch my worktree session has checked out in Claude Desktop's Code tab, and the session ignores them. Shouldn't it read config from its own branch?**

That was the older behavior. Claude Desktop v2.16120.0 (2026-09-29) changed worktree sessions on Claude Code 2.1.275 or later to read project settings, hooks and MCP servers from the project folder you opened, not from the branch checked out in the worktree. Make your configuration changes in that project folder. Where the session runs outside the folder, the folder's `.claude` config and `.mcp.json` are read-only to it, so the session can't edit them for you. The release also extended this behavior to Windows SSH hosts.